Before launching a veterinary clinic's appointment agent, its developer searched the request options for a flag that would let Claude reconsider its plan after each calendar lookup. No such flag is needed. The behavior is called interleaved thinking: after a tool returns, Claude can reason about the result before it makes another call or answers. In the Messages API it belongs to adaptive thinking and is on by default.

On a supported model such as Claude Opus 5.6, the developer only has to decide whether to read that reasoning. Setting `display` to `"summarized"` in the `thinking` parameter, shown here as a Python SDK argument to `client.messages.create`, lets the code read the thinking blocks in each response of the loop:

```python
thinking={"type": "adaptive", "display": "summarized"},
```

Each response then goes back whole, thinking blocks included, together with the next tool result.